# Glossary: customer-held storage in Enterprise Frontier Safeguards

These terms apply to Claude Platform organizations that serve their own customers and use Enterprise Frontier Safeguards (EFS).

**Customer-held bucket.** This is an Amazon S3 or Google Cloud Storage bucket that belongs to one of the organization's customers and serves as EFS storage. The organization registers it, the customer creates it along with any key, and the organization then links a workspace to that customer.

**User profile.** This is the record that identifies the customer. The bucket can be connected only after the customer has been onboarded and Anthropic has approved this profile.

**Organization Admin.** The person who connects the bucket must hold this role. The organization must also have checked its access to EFS and, when it will register a customer's key, its access to customer-managed keys.

**Test setup.** This Claude Console button is clicked by the organization after the customer confirms that they ran the setup. For Google Cloud Storage, the click comes 10 minutes after that confirmation so that the grants take effect. Until the test passes, the bucket can't be selected for a workspace.

**Finish setup.** This control appears beside the bucket in the Console. An admin who closed the dialog box clicks it before Test setup.

**`<organization ID>/<user profile ID>/`.** In a customer-held Google Cloud Storage bucket, the customer's folders sit under this prefix. Other EFS pages show the shorter `<organization ID>/`. The longer prefix covers `safeguards-data/slab/`, `review-responses/` and the access that the customer grants reviewers.

**`review-responses/`.** Anthropic reads the customer's responses to Safety Cases from this folder.